**Worked example: four verdicts from one pass of a Claude API latency search**

Suppose a team wants its ticket-summarizing service on the Claude API to answer faster, and it runs a measured search, weighing many latency changes against each other on its eval. All numbers here are illustrative.

First the team runs its current setup, the baseline, twice side by side over the same tasks with no candidate change included. The two runs score 91 and 89 and differ by 0.3 seconds. That gap is the noise: 2 points of quality and 0.3 seconds. The team writes its decision rules with these figures filled in, alongside a quality bar of 88.

A later pass, which runs several configurations (combinations of model, effort and thinking) interleaved with the baseline, returns four candidates.

- **A** has a point estimate of 87. That is under the bar but within the noise, so A is not failed yet and gets another pass.
- **B** scores 89. It is above the bar but also within the noise, so B gets another pass too. If either A or B is still inside the noise afterward, the report lists it as undecided.
- **C** clears the bar, and its cost per task is slightly over the cost limit, by less than the noise. C counts as within the limit. The limit is checked against the whole configuration, and "no more than today's cost" would get the same reading.
- **D** clears the bar and the limit, and the test chosen for a difference in seconds can't tell it from C.

C and D are therefore tied. The higher quality score wins. If quality doesn't settle it, the lower cost wins, and after that the configuration with fewer changes from the baseline.